**The skill listing in Claude Code**

The skill listing is the list of your skills, with their descriptions, that Claude sees on each turn in Claude Code. Claude Code caps it at a share of the context window, set by `skillListingBudgetFraction`. When the listing is over the cap, every skill's name stays, but the descriptions of the least-used skills are dropped. Claude can still invoke those skills, though it is less likely to choose one on its own.